**I keep running out. How do I get more Claude usage, and does it work the same for my company's Enterprise account?**

The route depends on the plan. On a paid Claude plan, including Pro, Max, Ultra, Team and seat-based Enterprise plans, you can purchase usage credits to increase your usage. Enterprise comes in two forms, so check which one your organization has. A seat-based Enterprise plan belongs in the usage-credit group together with Team. With a usage-based Enterprise plan, your usage is based on consumption instead. For your own Pro, Max or Ultra subscription, usage credits are the option to look at.